# Preflight checklist for a plugin upload

Run through these items before sending `POST /v1/organizations/plugins`, the Plugins API request that creates a plugin. It needs an Enterprise Admin API key with `write:plugins` and works for Claude Enterprise organizations only. Claude Console organizations and those with HIPAA readiness enabled are excluded.

**Files**

- [ ] The body is `multipart/form-data`, and `files[]` holds either one `.zip` or `.plugin` archive or one part for each file.
- [ ] For separate parts, every file name is the path within the plugin. The manifest is sent as `.claude-plugin/plugin.json`, because a bare `plugin.json` is not found.
- [ ] If the client cannot set those paths, the plugin is packed as a single archive.
- [ ] The request body is no larger than 200 MB (`413` otherwise), and the content meets the upload requirements (`400` otherwise).

**Destination**

- [ ] `marketplace_id` is either omitted or names an organization-owned `manual` marketplace. Omitting it selects the library marketplace, which is created on first use.
- [ ] The ID came from `GET /v1/organizations/plugin_marketplaces`. A marketplace outside the organization returns `404`.
- [ ] The target is not a member's personal marketplace, which returns `403`.
- [ ] The target is not synchronized from Git and holds fewer than 1,000 plugins. Either problem returns `400`. Choose another `manual` marketplace, or change the repository.

**Names**

- [ ] For the library marketplace, no skill in the plugin has an organization skill's name. A clash returns `409` `skill_name_taken`, which is resolved by renaming the skill or removing the organization skill in claude.ai.
- [ ] The script can handle a `409` with no `error_code`. Another upload of that name to that marketplace may be running, or a plugin that the API does not list holds the name. Retry with backoff, and change the manifest `name` if a few minutes do not clear it.